**What a Chat conversation leaves on disk**

*For Claude Desktop on 3P, do chats have their own storage format, separate from tasks? What do I delete to remove one?*

Claude Desktop on third-party (3P) stores Chat conversations the same way as tasks. Each conversation has two parts on the device. A session state file under `local-agent-mode-sessions/` records the conversation, and a working directory holds its contents:

- The transcript and the session audit log
- `uploads/`, with copies or hard links of the files attached to the conversation
- `outputs/`, Claude's scratch space, with the files that Claude creates during the conversation

Delete both the session state file and the working directory, and all of this is removed.